A parent whose daughter has ten years of programming experience worries that AI will make that experience worth less. He looks for the view of someone whose company already lets AI write most of its code.

Nicole Hedley, co-founder of the AI-native software development company Headstart, expects the opposite. In Anthropic's case study on Headstart, which reports that Claude writes 90-97% of the company's client code, she said: "My hypothesis is software engineers will be way more expensive, and the expertise will be more important with what good looks like, and how to plug the pieces together."

She names two kinds of expertise that she thinks will matter more: knowing what good looks like, and knowing how to plug the pieces together. Hedley herself calls this a hypothesis about the future.